The `git worktree lock` on a session's worktree stayed held after backgrounding as of Claude Code v2.1.248. A session moved to the background with `←` or `/background` keeps running without a terminal attached, and from that release it held the lock for as long as it ran. Before v2.1.248, backgrounding released the lock, which meant cleanup or `git worktree remove` could remove the worktree under the running session.